An account executive asked Claude Cowork to draft an update for his manager last week, and it already knew her name and how she likes updates written. Today, in a session running on his laptop, it knows neither. The difference is where Cowork runs.

Claude's memory, the context it retains from conversations, is shared between Chat and Cowork only when Cowork runs in the cloud. There it flows both ways: what Claude remembers from chats is available in the task, and what comes up in the task carries back to chat. Cowork sessions that run locally on his computer don't use memory, so he should run this task in the cloud. Claude Duet, a research preview for Pro, Max, and Ultra plans, also uses and adds to his memory.